A warehouse inventory vendor is adding plain-language stock summaries to three services: a C# desktop backend, a Go scanner gateway, and a Java order system. All three should reach Claude through the vendor's Google Cloud project, so the build files need updating.

Claude Models on Google Cloud (Anthropic managed), the Anthropic-run Claude API behind a Google Cloud project, has a beta SDK client for each language. C# gets `AnthropicGoogleCloudClient` from one package:

```bash
dotnet add package Anthropic.GoogleCloud
```

Go gets `googlecloud.NewClient()` this way:

```bash
go get github.com/anthropics/anthropic-sdk-go/v2/googlecloud
```

Java uses `GoogleCloudBackend` and takes two dependencies, shown here for Gradle:

```kotlin
implementation("com.anthropic:anthropic-java:3.27.0")
implementation("com.anthropic:anthropic-java-google-cloud:3.27.0")
```

A Maven build declares the same pair: group ID `com.anthropic`, artifact IDs `anthropic-java` and `anthropic-java-google-cloud`, both at version `3.27.0`.